"I fixed all the broken links and rebuilt the site," reports an agent that maintains a documentation website through the Claude API. The team's scoring model reads that conversation and awards full marks, though nobody has looked at the site's files.

For an agent that acts on an environment, the eval should grade the end state. A judge reading the transcript is grading narration, while the environment is the answer. The team runs each task in a disposable workspace, here a throwaway copy of the repository, and then scores what the agent left behind with code: tests pass, expected files are present, and nothing off-limits changed.

A model judge still has a narrow role. A rubric judge (scoring against written criteria) or a pairwise judge (comparing two results) is layered on only for taste dimensions that a check cannot see: readability, minimality of the diff, and quality of the PR description.